# Statefulness and data handling in Claude Managed Agents

A session in Claude Managed Agents (beta) is a stateful resource. This is true of conversational sessions, and equally of outcome-oriented sessions, in which the developer states what the end result should look like and the agent iterates toward it under a grader's feedback. The transcript of a session persists until the developer deletes it. Finishing an outcome is therefore a separate matter from removing its record: after the final evaluation, the session retains the history of that outcome and can continue as a conversation or take on a new outcome.

## Zero data retention

Outcomes are not eligible for zero data retention, abbreviated ZDR. One exception exists, and it has two parts that apply together: the Managed Agents must be self-hosted, and they must fall under Legacy ZDR. Any other arrangement is ineligible.

## HIPAA

Outcomes are also not eligible for HIPAA. The restriction is not peculiar to outcomes, since it applies to all Managed Agents sub-features. The self-hosted exception described above belongs to ZDR and does not extend to HIPAA.

## Scope by endpoint

These terms apply to three endpoints:

| Endpoint | ZDR | HIPAA |
| --- | --- | --- |
| `/v1/agents` | Not eligible, except self-hosted under Legacy ZDR | Not eligible |
| `/v1/sessions` | Not eligible, except self-hosted under Legacy ZDR | Not eligible |
| `/v1/environments` | Not eligible, except self-hosted under Legacy ZDR | Not eligible |

All three rows carry the same terms, so agents, sessions and environments are treated alike.